**Lecture notes: measuring and shrinking a prompt that holds async results**

*Topic: async tools in the Claude Messages API.* These are tools whose calls can stay open across turns. The application may send a running result (the call is still in progress) and a late result (delivered later in the conversation).

*Measuring.* Token counting accepts a request with async tools under the same rules as a Messages request. Three items appear in the total that are easy to forget: the wait tool, the text that the API adds to results, and any call that Claude still receives after a compaction summary.

*Shrinking by clearing.* Context editing is supported, with one firm limit. The `clear_tool_uses_20250919` edit leaves every async call and all of its results in place, including after the call has ended. A side effect follows. The edit's default trigger is `input_tokens`, and async results that can't be cleared can hold the prompt above that trigger. Each new ordinary tool result can then cause an older one to be cleared, and every such clearing invalidates the prompt cache. Setting `clear_at_least` makes the clearing happen in larger batches.

*Shrinking by summarizing.* Two features share the word compaction, and only one is usable here:

| Feature | Identifier | With async tools |
| --- | --- | --- |
| Compaction at a token threshold | `compact_20260112` edit | Supported |
| Compaction on demand | `compaction` parameter | Not available |

A request that sets `compaction` returns a 400 error if `messages` holds a running result or a late result. Waiting for all calls to end doesn't lift the restriction, because the error depends on those results being present in `messages`.